**String, object or list: choosing how to write an `ant` flag**

The shape of a Claude API field tells you how to pass it to the `ant` CLI. A plain value goes straight after its flag. An object is written as relaxed YAML with unquoted keys, or as strict JSON. A list grows by repeating the flag, one element each time, which is how `--tool`, `--event` and `--message` behave. The first two shapes appear in this beta command:

```sh
ant beta:agents create \
  --name "Research Agent" \
  --model '{id: claude-opus-5-6}'
```

Here `--name` is a scalar flag and `--model` a structured one. The flags that build lists are called repeatable.